Working out why a page built with utility classes breaks at one viewport width takes two steps: mapping each class back to its CSS properties, and reasoning about how those properties affect one another. The extra work exists because the framework has abstracted the CSS away. Anthropic raises this debugging difficulty, using Tailwind as the example, in its October 10, 2025 article "Build responsive web layouts".